After a merger, Tomás supports three groups that track work in different places. The mobile developers use Linear, the marketing staff plan in Asana, and the backend team lives in Jira with its notes in Confluence. He wants to know how many setups lie ahead if Claude is to reach all of them.

Claude Tag provides connection guides for these issue tracking services: Linear, Asana, and Jira and Confluence. Tomás needs three guides, since Jira and Confluence share a single one. They are Connect Linear, Connect Asana, and Connect Jira and Confluence. Every guide tells him how to create the credential as a dedicated identity, what to paste into the connect form, and which URL to enter under **Allowed websites**.

Personal logins should stay out of all three setups, because whatever the connected account can reach is available to every member of the channels where the connector applies.